Every new rule at a regional credit union's collections desk has been pasted into one agent's system prompt: call scripts, escalation steps and letter templates. The prompt has become hard to maintain, and a second agent now needs half of the same material.

Skills in Claude Managed Agents (beta, header `managed-agents-2026-04-01`) suit this kind of knowledge. A skill is a reusable, filesystem-based resource that gives an agent domain-specific expertise in the form of workflows, context and best practices, so that a general-purpose agent becomes a specialist. The developer can put the escalation procedure in one skill and the letter conventions in another, then reuse them across agents.

No routing code is needed to decide when a skill applies. Every skill works the same way: the agent uses it automatically when it is relevant to the task. Each added skill does take a modest share of the session's context window.